When a music-lessons platform cleaned up its wiki, the page recording how the Claude Enterprise MCP tunnel stack was installed disappeared. The Helm install still connects Claude to the lesson-calendar server, but nobody has the chart digest anymore.

There are two ways forward. The developer can use the MCP tunnel releases to find which version is installed and what its digest is, which suits a team that wants to stay on its current version. The other option is to upgrade the install to a new release.

An upgrade has prerequisites in some setups. A team that runs the stack from its own registry copies the new images before each upgrade, and a team that built images for a forward proxy rebuilds them on the new release first.